Streaming the events of a Claude Managed Agents session in PHP requires an HTTP client that streams, since the default buffered one never returns on an open-ended stream. Build it with `new GuzzleHttp\Client(['stream' => true])`. The PHP SDK accepts this client per request: on the beta `streamStream()` call, hand it over in `requestOptions` under the key `transporter`.

```php
$streamingClient = new GuzzleHttp\Client(['stream' => true]);
$options = ['transporter' => $streamingClient];

$stream = $client->beta->sessions->events->streamStream($session->id, requestOptions: $options);
```